A loop that archives each of a user's credentials in turn is unnecessary when the goal is to retire all of them in Claude Managed Agents (beta). One request purges every secret in the user's vault and still leaves the records available for audit purposes. That request is `POST /v1/vaults/{id}/archive`, whose effect cascades from the vault down to its credentials. Future sessions that reference the vault fail once it is archived.